**`service_tiers[]` filter in the usage report**

`service_tiers[]` limits the Admin API's `usage_report/messages` report to usage from the service tiers it names. It is an array query parameter, so its value is a list even when only one tier is wanted. With the value `["standard"]`, the response covers standard-tier Claude API usage and nothing else. Calls to this Anthropic endpoint need an Admin API key in the `sk-ant-admin...` format. In Python, the filter is one entry in the params dictionary given to `requests.get`:

```python
"service_tiers[]": ["standard"],
```